**I've run plenty of mail merges. What counts as "personalized" for outreach-composer, and which angles does it prefer?**

For the outreach-composer skill in Anthropic's Small Business plugin, a personalized email is one that could only have been sent to that person. A template with the company name merged in does not qualify. For each prospect it looks for a hook, a specific reason for writing, ranked from strongest to weakest:

1. A buying signal from `lead-finder`, such as a permit filed, a location opened or a role posted.
2. A shared connection or customer.
3. Something specific about the prospect's business that the owner can genuinely speak to.
4. A relevant result the owner produced for a similar customer.